**Q: Comparing `/eval-builder` runs over a couple of weeks while tuning `REVIEW.md`. What needs to stay fixed?**

Hold three things steady. Disable Claude Code auto-updates, keep the same model for every run, and keep the same test set, which is the saved list of past pull requests that `/code-review` is scored on. With those fixed, the runs stay comparable while you edit `REVIEW.md`. If you plan to add pull requests, do so before you begin testing rules.

For code review evals, the session model has to be something other than Claude Opus 5, such as Claude Opus 5.5. Leave telemetry on, because `DISABLE_TELEMETRY` and `CLAUDE_CODE_DISABLE_NONESSENTIAL_TRAFFIC` turn `/eval-builder` off. The command is in public beta for Claude subscriptions on Claude Code v2.1.346 or later.